When mouse wheel scrolling in Claude Code moves too fast or too slowly, you can tune the speed interactively from within the session. This adjustment exists only under fullscreen rendering, and the JetBrains IDE terminal is excluded even then. The command that opens it is `/scroll-speed`, typed at the start of a message.